A real-estate software vendor hosts listing-writer agents for many brokerages on one self-hosted Managed Agents server. The team wants automatic reviews that flag risky sessions, but the console has no page for them.

The feature they are looking for is risk detection, and certain server setups switch it off. It is off on a server set up for several tenants, which matches this vendor's arrangement. It is also off on a server configured to reject calls that have no workspace. In both of those cases, the startup log contains this text:

```
risk_detection.serve stays off
```

A separate cause is authorization: risk detection is off when you use your own authorization service. The vendor's engineer should search the startup log for the line above and also check whether a custom authorization service is in use, since either condition explains the missing feature.